**Q: Claude Fable 5 supposedly always thinks, yet I see no readable reasoning in its responses. How do I get the full chain of thought?**

You can get summaries, but the raw chain of thought is never returned. On Claude Fable 5 and Claude Mythos 5, the `thinking.display` setting defaults to `"omitted"`, which explains what you're seeing. Claude Opus 4.8, Claude Opus 4.7 and Claude Mythos Preview have the same default. Set `display: "summarized"` within `thinking` to receive readable thinking summaries.

One more rule applies to multi-turn conversations on the same model: pass the thinking blocks from earlier responses back unchanged. Don't edit them when you build the next request to Claude Fable 5 or Claude Mythos 5.